Each connection to a Claude Managed Agents thread stream previews one thread, the one it reads, so a connection following one subagent shows no preview text from another thread. Live previews of a subagent's output arrived on July 22, 2026 for `GET /v1/sessions/{session_id}/threads/{thread_id}/stream`. To see the text while the model is generating it, a client adds the query parameter already known from the session-level stream, `event_deltas[]`.